A backend engineer named Tobias inherits a Go service that shells out to `curl` to POST to `/v1/dreams` on the Claude API, then parses the output into a loose map. He wants a typed call that the compiler can check.

The beta method `client.Beta.Dreams.New` in the Anthropic Go SDK (anthropic-sdk-go) replaces that workaround. It creates a dream, the resource that the SDK represents as `anthropic.BetaDream`, by sending POST /v1/dreams. The arguments are a context and an `anthropic.BetaDreamNewParams` value, with no ID. The return values are `(*anthropic.BetaDream, error)`. The method is named `New`, and it sits under `client.Beta`.

```go
// client is an existing SDK client
var params anthropic.BetaDreamNewParams // fill in first
dream, err := client.Beta.Dreams.New(ctx, params)
if err != nil {
	return err
}
```